For an internal hack day, an employee builds a meeting-icebreaker page whose JavaScript calls the Claude API directly, with no server. Every call returns a 401 with this message:

```
CORS requests are not allowed for this Organization because of custom retention settings
```

The API key is not the problem. This ending appears only when a data retention arrangement, such as zero data retention (ZDR), is what blocks requests sent straight from a browser. Had any other organization or workspace setting been responsible, the message would finish with `because of its settings`.

Both versions have the same remedy. No edit to the browser's request gets it accepted, so the employee adds a small back end: the page sends its input to that server, and the server calls the Claude API and returns the result.